Grace, a hospital group's help desk lead, has tickets saying that messages to Claude fail in Outlook. The group connects the Office add-ins through an LLM gateway that was set up long ago and offers only older Claude models.

The model list is the place to look. On third-party platforms (Amazon Bedrock, Google Cloud Vertex AI, Microsoft Foundry, or an LLM gateway), Claude for Outlook supports Claude Opus 4.7 and later and Claude Sonnet 5 and later. Earlier model generations are not available on the Outlook surface. Having a supported model is only part of the requirement: the connection must offer it under an ID that Outlook accepts, and otherwise messages in Outlook can fail. Grace should ask the gateway team to make Claude Opus 4.7 or later, or Claude Sonnet 5 or later, available under such an ID.